Two kinds of request in a genealogy app repeat material. Quick lookups share one long, fixed set of instructions, while research chats resend a thread that keeps getting longer. The Rust developer wants Claude Opus 5.6 to reuse the repeated input in both cases.

Prompt caching on the Claude API covers this, and the beta Rust SDK accepts the `cache_control` marker in two places. Setting it on a block picks the exact breakpoint, which suits the fixed instructions:

```rust
use anthropic::types::messages::{CacheControl, TextBlockParam};

let system = TextBlockParam::new(long_system_prompt).cache_control(CacheControl::ephemeral());
let params = params.system([system]);
```

Setting it on the request caches up to the last cacheable block, so the developer doesn't choose a block. That fits the research thread:

```rust
let params = params.cache_control(CacheControl::ephemeral());
```

After sending either one with `client.messages().create(params).await?`, `message.usage.cache_read_input_tokens` reports what was read from the cache.